A marketing team wants Claude to speak in its busy campaign channel only when someone tags it. After the change, a manager notices Claude answering an untagged follow-up in a thread and files a bug.

The right setting in the Claude Tag API (beta, Claude Enterprise organizations only) is `reply_mode` with this value, shown in claude.ai as **Only when @-mentioned**:

```json
{"type": "mention_only"}
```

In this mode Claude replies when a person @-mentions it, with two exceptions. It can respond without a mention inside a thread it is already part of, which matches what the manager saw if Claude had joined that thread earlier. It also answers a person's unmentioned messages in a code channel, meaning a channel started from another channel. The developer can close the report and tell the team about both cases.